**`run_one(prompt)` turns exceptions into text**

`run_one(prompt)` is the function each worker thread calls in Anthropic's orchestration mode example, a Python agent on the Claude API where `claude-opus-5-6` fans tasks out to subagents. It calls `journaled`, which returns a recorded result for the prompt or else runs `run_subagent`, a small nested agent loop. Any exception is caught and rendered as a string naming the error type and message, so the other subagents carry on. The enclosing `run_workflow` flags `is_error` as true solely when it received no usable subtasks.

```python
def run_one(prompt: str) -> str:
    try:
        return journaled(prompt, lambda: run_subagent(model, prompt))
    # One failed subagent must not end the run
    except Exception as error:
        return f"(subagent failed: {type(error).__name__}: {error})"
```